Kwame keeps a browser tab open just to see whether his teammates have approved his branch. The Claude Code status line can print that state instead, since its script receives a `pr` object in the JSON on stdin.

The object appears only while an open pull request or GitLab merge request is found for the current branch, and it is removed once that request merges or closes. Its `number` and `url` fields identify the request. Merge request data requires Claude Code v2.1.234 or later.

Two fields may be independently absent even when `pr` exists. `pr.review_state` is `approved`, `pending`, `changes_requested` or `draft`. `pr.kind` is `mr` for a GitLab merge request, is absent for GitHub pull requests, and also needs v2.1.234 or later.

```bash
jq -r 'if .pr then "#\(.pr.number) \(.pr.review_state // "")" else empty end'
```